**New training or existing courses: the two uses of the Articulate plugin for Claude**

The Claude marketplace listing for the Articulate plugin names two key use cases and two tools. The plugin connects Claude to Articulate for building interactive training from within Claude, and its uses divide between making something new and finding something that already exists. The table pairs each use case with the tool whose name matches it.

| | New training | Existing courses |
|---|---|---|
| Key use case as listed | Create a training outline | List trainings |
| Tool with the matching name | `generate_course_outline` | `list_courses` |
| What the user does | Describes the training being created | Searches and browses existing courses |

The wording differs slightly between the use cases and the tools. The use cases speak of a "training outline" and of "trainings", while both tool names use the word course, in the singular in `generate_course_outline` and in the plural in `list_courses`.

Someone who has a subject in mind and wants a structure for it is in the first case. That person tells Claude the topic, the goals, the audience and the desired depth, and then reviews the resulting outline in Articulate before generating the full content. Someone who wants to see which courses they already have is in the second case, and can search and browse those courses through the plugin.